A warehouse planner inherited a workbook with a button that runs an old automated routine every Monday. The routine has started failing, and he hopes Claude can repair and run it from the Excel sidebar. He would also like a what-if grid built as an Excel data table.

Claude for Excel, the add-in for Pro, Max, Team and Enterprise plans, does not support either request. Macros and VBA operations are unsupported, and so are data tables. He has to handle those two jobs outside the add-in.

Other parts of his workbook are within reach. Claude for Excel can sort, filter, edit pivot tables, apply conditional formatting and create data validation dropdowns when asked directly. It can also change an assumption while keeping formula relationships intact, so that downstream cells recompute correctly.